**Post-incident review: an unguarded partner API in a Claude-based trail finder**

**Background.** Our hiking service uses Claude to match a hiker's description to trails in our database. We run it as a non-promptable offering, which on Claude Platform requires limits that the product enforces. Five practices keep such limits working: screen requests and replies, check for workarounds, test the limit, monitor the limit, and fix gaps in the limit. This incident involved three of them.

**Detection (monitoring).** We watch for replies that go past the limit. The on-call engineer found several replies unrelated to trails, all sent to a few accounts that kept trying to get around our restrictions. Repeated attempts call for throttling or blocking, so we throttled those accounts and later blocked two.

**Cause (workarounds).** The web app enforced the limit, but the API that we expose to partner apps passed requests to Claude without it. An offering whose web app has a limit while its API has none might still be promptable. We should have listed every route to Claude and looked for ones that skip the limit.

**Decision (fixing gaps).** We asked whether the gap could be closed promptly. Had the answer been no, we would have had to treat the trail finder as promptable, and the requirements for promptable offerings would have applied. Anthropic lists those in "Requirements for promptable and non-promptable offerings." The fix turned out to be small, and we routed partner traffic through the same checks as the web app.

**Follow-up.** Each new endpoint now gets a review for paths to Claude that bypass the limit.